**Design note: an internal wrapper for Plugin deletion**

This note describes a small service that deletes Plugins for a Claude Enterprise organization through the Claude API. It wraps `DELETE /v1/organizations/plugins/{plugin_id}`, the Plugins API's permanent Delete Plugin endpoint. The design does not apply to Claude Platform (Claude Console) organizations or to organizations with HIPAA readiness enabled, which cannot use the Plugins API.

**Input.** The endpoint has a single path parameter, the string `plugin_id`. Plugin IDs start with `plugin_`, so the wrapper rejects any value without that prefix before sending a request.

**Throughput.** The organization is allowed 60 requests per minute, and the allowance is not reserved for deletions. All Plugins API requests that create, change, or delete something share it. The wrapper therefore queues its calls and leaves room for other jobs that write to the Plugins API.

**Success.** The wrapper records a deletion when it receives HTTP 200 and a `BetaDeletedPlugin` object:

```json
{
  "id": "plugin_01JyHfbRkZvD1gW7oTqXc3Ne",
  "plugin_id": "plugin_01JyHfbRkZvD1gW7oTqXc3Ne",
  "type": "plugin_deleted"
}
```

**Failure.** For any other response, the wrapper logs the HTTP status and, when it is present, the value of `error.details.error_code` from the body. It recognizes the two codes specific to this endpoint, `cmek_key_disabled` (HTTP 400) and `sandbox_egress_restricted` (HTTP 403). A fallback branch handles everything else, since the general HTTP errors that apply to any method can occur on this one too.